**How do I fetch one spend limit increase request by ID in the Claude API?**

Call the Get Spend Limit Increase Request endpoint, which belongs to the Claude API's beta organization endpoints. It is a `GET` with the request's identifier in the path:

```
GET /v1/organizations/spend_limit_increase_requests/{spend_limit_increase_request_id}
```

Replace `{spend_limit_increase_request_id}` with the ID of the request you want, and the endpoint retrieves that single spend limit increase request. The same path without the ID segment is a different endpoint, List Spend Limit Increase Requests, which lists the organization's requests most recent first.